**Skill chain of the Scribe Transcription Pipeline**

In the partner-built Zoom plugin for Claude, the Scribe Transcription Pipeline use case names three skills that work together. The `scribe` skill is the primary one. Two others are optional: `rest-api` serves as a storage or download source, and `webhooks` is used for webhook hardening. Each skill is defined by its own `SKILL.md` file, which the use case links as `../../scribe/SKILL.md`, `../../rest-api/SKILL.md` and `../../webhooks/SKILL.md`.